A backend engineer plans to gather web results and pass them to a script that sorts and stores them. Before committing, he asks what shape the output arrives in, since parsing loose prose would mean extra work.

With the Tavily plugin for Claude Code, the answer is JSON, a structured text format that programs can read. The plugin's marketplace listing states: "Results are structured as JSON for easy downstream processing." Downstream processing here means whatever happens to the results afterward, such as his sorting and storage script. Tavily's skills cover web search, content extraction, crawling, URL mapping and research, and they are powered by the Tavily CLI. The stated reason for the JSON structure is to make those later steps easy.